After her company closes two branch offices, Hannah has to clean up the automated call-answering setups in Zoom Phone and create one for a new location.

The Zoom Phone API's Auto Receptionists tag covers this, as listed in the Phone reference of the Zoom plugin, a partner-built Claude plugin in anthropics/knowledge-work-plugins:

```
GET    /phone/auto_receptionists
POST   /phone/auto_receptionists
GET    /phone/auto_receptionists/{autoReceptionistId}
PATCH  /phone/auto_receptionists/{autoReceptionistId}
DELETE /phone/auto_receptionists/{autoReceptionistId}
```

On the collection path, GET lists auto receptionists (`listAutoReceptionists`) and POST adds one (`addAutoReceptionist`). On the path with `autoReceptionistId`, GET reads one (`getAutoReceptionistDetail`) and PATCH updates it (`updateAutoReceptionist`). The delete operation, `deleteAutoReceptionist`, carries a condition: it deletes a non-primary auto receptionist. Hannah should use it only for branch receptionists that are non-primary.